The "Meeting Details with Event Subscription" guide in the partner-built Zoom plugin for Claude has two best practices that concern the REST API. "Fetch meeting details first" advises retrieving the meeting through the API so that the integration has context before webhook events arrive. "Implement retry logic" is advised because REST API calls may fail transiently. The guide fetches details with `GET /meetings/{meetingId}` and supplies a sample retry function named `getMeetingWithRetry`.